**Q: Auth times out and none of my callbacks fire. I can register the listener with `SetEvent()` after calling `SDKAuth()`, so that isn't the cause, is it?**

It can be. For callbacks that don't fire in the Zoom Meeting SDK on Windows, the quick reference in the partner-built Zoom plugin for Claude (written for v6.7.2.26830) names two steps: add a Windows message loop, and verify that `SetEvent()` is called first. The plugin's checklist marks setting the listener after `SDKAuth()` as too late and shows this order as correct:

```cpp
AuthServiceEventListener* authListener = new AuthServiceEventListener(&OnAuthComplete);
authService->SetEvent(authListener);
authService->SDKAuth(authContext);  // Now callbacks will work
```

For an authentication timeout, the quick reference's fix is also to add a Windows message loop, so both of your symptoms share that remedy.